A design studio founder is moving from her individual Claude Pro plan to a Team plan midway through a billing period. She's set herself reminders to cancel the old plan and chase a refund so she doesn't pay twice. She can delete both reminders.

Upgrading from Claude Pro, Max, or Ultra to a Team plan cancels the individual subscription automatically. She receives a prorated refund for the unused portion of the billing period, with no manual request needed. Any prepaid usage credits on her individual account are refunded as well.

One exception matters: a Pro, Max, or Ultra subscription bought through the Apple App Store can't be upgraded to Team in place. That subscription must be cancelled first in Apple ID settings, and its refund requested from Apple directly.